An archivist digitizing several large collections must decide whether each helper agent should start fresh for every job or stay on and keep what it has learned about one collection. The choice separates two patterns in Anthropic's April 2026 article on multi-agent coordination, and Anthropic names the difference worker persistence. In orchestrator-subagent, the lead agent spawns a subagent for one bounded subtask, and the subagent terminates after returning a result. In agent teams, the worker agents, called teammates, stay alive across many assignments, accumulating context and domain specialization that improve their performance over time. The coordinator assigns work and collects outcomes but doesn't reset workers between tasks. If the collections can be processed independently, agent teams would let each worker build up context about its own domain.